**Q: `sources.enabled.slack_channel.slack_channel_id` on `anthropic_beta_claude_tag_slack_workspace` is the Slack channel ID, the one starting with `C`, right?**

No. In the Anthropic Terraform provider (public beta), that attribute is a read-only string holding the channel's identifier, and the value starts with `slch_`. Slack's own channel identifiers, which begin with `C` or `G`, appear in this resource under a different name, `channel_id`, inside `slack_grid_channel.slack`.

The `sources` attribute reports the settings level each setting comes from, and `slack_channel` is one of those levels. It has the same shape under `enabled`, `environment_id` and `guest_policy`, with each path holding a `slch_` identifier:

```
sources.enabled.slack_channel.slack_channel_id
sources.environment_id.slack_channel.slack_channel_id
sources.guest_policy.slack_channel.slack_channel_id
```